**Q: How do I pick an output style from the Python Agent SDK? Do I pass a dict?**

Use the `settings` option, which takes a JSON string or a file path. In the Python Claude Agent SDK, `outputStyle` is set through `settings`, and it accepts either of these values:

- a JSON string, such as `'{"outputStyle": "Explanatory"}'`
- a path to a settings file that sets `outputStyle`

```python
options = ClaudeAgentOptions(
    settings='{"outputStyle": "Explanatory"}',
    setting_sources=["user"],
)
```

An output style is a saved markdown file of instructions that changes Claude's role, tone, and output format. The SDK loads output styles when your options include `setting_sources=["user"]` or `setting_sources=["project"]`.